# Charging departments per scanned document

A coffee roaster's IT group bills each department for documents screened, adding one to a tally per incoming call. Sales disputes an invoice that is higher than the number of files it attached.

Those calls are Inference hooks file frames (Claude Enterprise only; file checks are in beta), and frames aren't files. One file can reach the AI security server more than once, each time with its own `request_id` and its own verdict. A document attached in a chat or a project can produce two frames, and nothing links them. Uploading the same file again produces a new frame as well.

Bill per frame evaluated and call it that. Keep the tally out of the decision, too: base each verdict only on what the frame holds, so that the same file gets the same answer whenever it appears.